An internal IT helpdesk bot gains a new printer-reset action while hundreds of support conversations are still open. The team wants to ship it today, but fears that a longer tool list will spoil the reasoning that those conversations carry forward.

On the Claude API, replayed thinking blocks (Claude's reasoning from earlier turns) go through the preserved-thinking prefix check, which tests whether the conversation before each block is unchanged. One kind of addition passes it: a tool marked `defer_loading: true` that nothing in the conversation has referenced yet. The team adds the printer-reset entry to `tools` with its name, description and `input_schema`, and sets `defer_loading: true` on that entry. Both conditions matter. The tool has to be deferred, and it has to be unreferenced so far. Under those conditions the open conversations keep valid thinking blocks.